**Q: My requests never set effort. After I switch from Claude Fable 5.1 to Claude Fable 5.2, will I land on a different level without noticing?**

No, the default stays where it was. Effort is the parameter that controls how deeply the model thinks, and on Claude Fable 5.2 it defaults to `high`, the same as on Claude Fable 5.1. A request that omits effort therefore runs at `high` before and after the switch.

Claude Mythos 5.2 follows the same rule. Both models support all five effort levels, so you can pick any of them explicitly when the default doesn't suit a task. Anthropic publishes recommended effort levels for Claude Fable 5.2, which are worth reading before you choose.